**`generate_dataset`**

`generate_dataset` is a method of the Python `PromptEvaluator` class, the evaluation pipeline wrapper in Claude Academy's "Claude with Amazon Bedrock" course. It creates test cases for a prompt, and you specify three things:

- `task_description`: what the prompt should do
- `prompt_inputs_spec`: the inputs the prompt requires
- `num_cases`: how many test cases to generate

```python
dataset = evaluator.generate_dataset(
    task_description="Write a compact, concise 1 day meal plan for a single athlete",
    prompt_inputs_spec={
        "height": "Athlete's height in cm",
        "weight": "Athlete's weight in kg",
        "goal": "Goal of the athlete",
        "restrictions": "Dietary restrictions of the athlete"
    },
    num_cases=3
)
```